# Design Note: Token Limits and Timeouts in a Shared Claude Opus 5.6 Client

A shared API client often holds a few numeric defaults that were tuned for Claude Opus 5.5. Three of them need review for Claude Opus 5.6. The output cap is named `max_tokens` in the API, `maxTokens` in the Java and PHP SDKs, and `MaxTokens` in the C# and Go SDKs.

**Ceiling for batch requests.** With Claude Opus 5.5, the `output-300k-2026-03-24` beta header permits a higher output limit on batch requests. The header does nothing for Claude Opus 5.6, and a `max_tokens` value above the standard limit produces an error. Decision: batch requests to Claude Opus 5.6 stay within the standard limit whether or not the header is still sent.

**Floor for compacted conversations.** Compaction is a beta feature in which the model writes a summary of the conversation. Claude Opus 5.6 summaries run longer than those of Claude Opus 5.5, and a small `max_tokens` can cut one off or leave it missing. Decision: conversations that use compaction get a cap with room for the summary.

**Idle timeout for streams.** Under `display: "summarized"`, Claude Opus 5.5 sends thinking summaries while it reasons, but Claude Opus 5.6 holds each one until the reasoning ends. The rest of the response still streams. During the thinking period, the API sends an empty `thinking_delta` event roughly once per second. Decision: any event resets the idle timer, including an empty one, and the client exposes a progress state that interfaces can display while no text is arriving.